**Bare `/btw` in Claude Code**

`/btw` is the Claude Code command associated with the side-question panel. Version 2.1.212, released July 17, 2026, changed what the bare command did, meaning `/btw` entered with no text after it. It reopened the side-question panel on the most recent exchange, from which the user could browse earlier answers.